Enterpret's Claude marketplace listing states that the product brings together customer feedback from 50+ sources. The examples it names are Zendesk, Intercom, Salesforce, Gong, the App Store, Google Play, G2 and Qualtrics, and the listing indicates that there are more beyond those eight.